**One model that reads both Sonnet 5.6 and Fable 5.2 reasoning**

A history containing thinking blocks from both Claude Sonnet 5.6 and Claude Fable 5.2 keeps all of that reasoning on Claude Opus 5.6. That model also reads Mythos 5.2, Opus 5.5, Opus 5, Sonnet 5.5, Haiku 5.5, and its own earlier blocks. Add a turn from Fable or Mythos at version 5.1 or 5, and that turn's reasoning is the part Opus 5.6 answers without, since it can't read those four models.